**My chat app keeps resending the whole history and it's getting huge. Can the Claude API shrink old turns for me?**

Yes. Compaction is a beta Claude API feature built for long conversations. Once a request's input tokens reach the compaction trigger, which defaults to 150K, the API summarizes the earlier context automatically. The summarizing happens on the server, so you don't write or call a summarizer yourself.

The feature works on Claude Fable / Mythos 5, 5.1 and 5.2, Claude Opus 4.6 and later, and Claude Sonnet 4.6 and later. You enable it on the request, and the API returns a `compaction` block that your app must include in later requests.